Distributed Zoom meeting creation and event processing, with concrete fallback patterns, is what "High-Volume Meeting Platform" addresses. Programmatic creation, updating, and management of meetings is in "Meeting Automation", and provisioning users while scheduling meetings in a single flow is in "User and Meeting Creation". Pairing REST retrieval with events has two guides: "Meeting Details with Events" for webhook event streams and "Retrieve Meeting and Subscribe Events" for event subscriptions. All five are indexed by the `zoom-general` skill of the Zoom plugin in anthropics/knowledge-work-plugins.